The beta header for Claude Managed Agents has the value `managed-agents-2026-04-01`, and it is required. A beta header is the mechanism that gives access to experimental features and new model capabilities before they become part of the standard API. Managed Agents is in beta on the Claude API and on Claude Platform on AWS, and it includes agents created with the Claude Console agent builder.